**Did Claude Opus 5.5 really outscore Claude Fable 5.2 on research, and did that hold up?**

I've done enough evals to distrust a single gap. How solid is this one?

Treat the size of the gap cautiously. In Anthropic's November 3, 2026 runs of DeepResearch Bench II, on 44 fully graded research tasks, a pre-release Claude Fable 5.2 at `high` effort trailed Claude Opus 5.5 at `medium` by 1.9 points (95% interval -3.6 to -0.2). It also cost 2.9 times as much, $4.86 versus $1.68 per task.

More runs followed on November 6 and 7. With the same tool behavior, a search tool that cuts queries over 120 characters, Claude Fable 5.2 was 0.9 points behind on 43 tasks. That interval stretches from 1.0 above to 2.7 below, taking in both zero and the earlier 1.9.